**Can a colleague's publish move a pin I set?**

*I pinned our organization-owned plugin through the Claude Enterprise Plugins API and figured it was locked to that version for good. Then a member published into it.*

The pinned state is what lasts; the version can change. Three actions set `served_version_pinned: true`:

- choosing a version with `POST /v1/organizations/plugins/{plugin_id}`
- an administrator choosing a version in claude.ai
- a member or administrator publishing a version into the plugin, once the publish goes through

Any of them can pin the plugin again later, to the same version or another one. A publish that goes through is therefore served and pinned, replacing your choice. What nobody can do is unpin the plugin.